**Workspace API keys and the Claude Code workspace exception**

Workspace API keys are not cut off by a membership change: when a user is removed from an organization on Claude Platform, these keys go on working. One workspace is an exception. In the Claude Code workspace, every key is bound to the member who created it, and removing that member makes the key stop working. An offboarding flow built on the Admin API therefore gets a different result for that workspace than for the others.